**Auto-archive and auto-pause of Managed Agents deployments**

Auto-archive and auto-pause are the two ways a Claude Managed Agents scheduled deployment reacts when something it depends on goes away. Auto-archive happens if the deployment's agent is archived or deleted. Auto-pause happens if a subagent is archived, or if the environment or a vault that the deployment needs is archived. In the pause case the next run is recorded as failed, and the deployment can be fixed and resumed.